**I'm searching a user's debug log for "refused by acme-guard" and finding nothing, yet their mod isn't loading. What should I look for?**

That wording belongs to versions before Claude Code v2.1.326, where the line read `refused by acme-guard:` followed by your reason. On v2.1.326 or later, when a policy mod named `acme-guard` leaves out a user's mod by emptying `provides.modules` in its `plugin.register` hook, the debug log has a line that includes this text:

```text
hooks module left out by acme-guard
```

A policy mod is your organization's mod that decides which other mods load. Start the session with `claude --debug` to read the log. In a session that hot-reloads a plugin directory, the line also reaches the transcript.